Each morning a fund administrator needs to confirm that the main books agree with the detailed records for yesterday's trades. At month-end she repeats the check for the whole period. Finding mismatches is only half the job; she also wants a sense of what probably caused each one.

The `gl-recon` skill in the Fund Admin plugin for Claude covers this. It reconciles the general ledger (GL) to the subledger, the detailed record behind it, for either a trade date or a period. Matching happens at the position level or the transaction level. The skill surfaces breaks, meaning items that fail to match, and classifies each break by its likely cause. Fund Admin intends `gl-recon` for daily or month-end reconciliation, so the same skill fits both her morning check and her period-end run.